Connecting an AI tool directly to existing services and internal systems was what settled the choice for HubSpot's engineers. The connection was possible through the Model Context Protocol (MCP), for which Claude Code offered first-class support, and HubSpot's case study calls that support decisive for engineering. More broadly, HubSpot evaluated multiple AI tools and came away naming Claude as one of its preferred solutions in the company's AI tech stack.